A developer reviewing the security of machine-to-machine authorization in the Model Context Protocol (MCP), as designed for the OAuth client credentials flow, is pointed to the OAuth security guidance that already exists. That reference is how SEP-1046, "Support OAuth client credentials flow in authorization", dated 2025-07-23, handled the security implications of the new flow. The proposal records the design as it was accepted and does not include later protocol changes, which are found in the current MCP specification and its changelog.